**`merchant_agent/memory.py` and its extraction prompt**

`merchant_agent/memory.py` holds the memory extraction prompt of the reference merchant agent in Anthropic's anthropics/commerce-agents repository. This prompt sets what the agent may take into memory. It admits what the operator, the person working in the back office, stated about running the operation. It excludes anything drawn from listings, reviews, buyer messages or metrics, and it also excludes anything about an identifiable customer.